**Only the first lookup gets answered**

A sailing trip planner gives Claude three tools: tides, wind forecast and marina availability. A user asks whether Saturday works for a crossing. The developer's loop was written on the belief that each response holds one tool request, so it runs the first one it finds and ignores anything after it.

That belief does not hold on Claude Platform. With parallel tool use, Claude can call several tools in one response. For the Saturday question, a single response may ask for tides, wind and marina space together, since none of those lookups depends on another.

These are custom tools, so the developer's code runs them and returns the results. The loop should go through every tool call in the response, run each one and return a result for each, instead of stopping after the first.